Managed Agents environments, part of the Claude Managed Agents beta, hold the sandbox configuration that an agent's sessions run with. Each one is created once and persists until someone archives or deletes it. The platform keeps no versions of an environment. When an environment is updated often, the developer should record each change separately, because that record is what shows which configuration a particular session used.